**`display_color`**

`display_color` is an optional parameter of the Claude API's Create Workspace endpoint, `POST /v1/organizations/workspaces`. Its value is a hex color code that represents the Workspace in the Anthropic Console. The string must match the pattern `^#[0-9A-Fa-f]{6}$` and has a maximum length of 7 characters: a `#` followed by exactly six hexadecimal digits, in uppercase or lowercase. The returned Workspace object carries a field of the same name.

```json
{
  "name": "Workspace Name",
  "display_color": "#6C5BB9"
}
```